5,000ms for prompts and 10,000ms for files are the default waits in Claude Enterprise's Inference hooks before an AI security server is treated as unreachable. Neither can exceed 10,000ms or drop below 1ms. The clock runs over the whole exchange with the server; for a file, transmitting the frame is part of it. The prompt budget is **Prompt verdict timeout (ms)**, best set as low as the server can reliably achieve. The budget for file checks, which are in beta, is set independently as **File verdict timeout (ms)**.